**`/mnt/session/outputs/` and the call that lists it (Claude Managed Agents)**

`/mnt/session/outputs/` is where the artifacts of a Claude Managed Agents session land. A session is one run of the hosted agent, and artifacts are the files that it produces. Application code obtains the list of them by scoping a file listing to the session's ID:

```
files.list({scope_id: session.id, ...})
```

The `...` stands for any remaining arguments, and `session` is the session whose outputs are wanted.